Three outcomes are possible for where an end customer's data lives and who handles Safety Case review when a company (the platform) serves Claude to its customers through Amazon Bedrock with Enterprise Frontier Safeguards (EFS). The data can sit in the platform's bucket with the platform reviewing, in the end customer's bucket with the end customer reviewing, or in Amazon's storage with Amazon reviewing. The third applies to customers who are not eligible. For eligible ones, the platform picks between the first two, customer by customer, by deciding who holds the S3 bucket and KMS key.